# Comparing the Citation Tags in marketing-claims-review

Every citation in a review from the marketing-claims-review skill (product-legal plugin, Anthropic's claude-for-legal repository) is supposed to carry a tag that shows where it came from. Citations drawn from model knowledge are split into three tiers in place of one blanket "verify" label. In the table, FTC is the Federal Trade Commission, NAD is the National Advertising Division, and UDAP refers to unfair or deceptive acts or practices.

| Tag | What it covers | Checking expected |
|---|---|---|
| `[settled]` | Stable, well-known statutory and regulatory references, such as FTC Act § 5 or Lanham Act § 43(a) as a concept | Verify before approving copy, at lower priority |
| `[verify]` | Specific FTC enforcement actions, NAD decisions, state UDAP statutes, sector-specific rules, platform policies, case holdings, thresholds, effective dates and recent updates | Should be verified |
| `[verify-pinpoint]` | Specific subsection letters, CFR subpart references and case paragraph numbers | Always verify against a primary source |

The strictest treatment goes to pinpoint citations because the skill holds that they carry the highest fabrication risk.

Citations that did not come from model knowledge are labeled by origin.

| Origin | Tag |
|---|---|
| Retrieved by a tool | `[Westlaw]`, `[CourtListener]`, `[FTC site]`, `[NAD]`, `[platform policy]` or the MCP tool name |
| Found by web search | `[web search — verify]` |
| Supplied by the user from substantiation files | `[user provided]` |

Claude is instructed never to strip or collapse any of these tags. The skill's reasoning is that tiering shows where the real verification work lies, since "a reader who verifies everything verifies nothing."